**Q: Our Claude Desktop on 3P rollout has a setting called "Auto mode." I'm new to this. What does it do?**

Auto mode puts a safety classifier in charge of reviewing Claude's actions. As Claude works in a session, the classifier reviews its actions and blocks the ones it judges risky.

One requirement applies before you plan around it: Auto mode needs a model that supports it, so check the model your deployment uses.

Administrators control the mode in Claude Desktop on 3P with the `autoModeEnabled` key. They can also use the `autoModeRules` key to tell the classifier what the organization trusts and to add block or allow rules.